**How to contact Anthropic's Support team as a Claude API user**

Anthropic currently maintains three main resources for support and assistance with the Claude API. When a question needs the Support team itself, an API user has two ways to make contact. One begins in the Claude Help Center, Anthropic's site of help articles at support.claude.com. The other begins inside the user's Claude Console account.

*From the Claude Help Center*

1. Open the Claude Help Center.
2. Look at the bottom right of the page for the message icon.
3. Click the message icon to contact the Support team.

*From the Claude Console*

1. Open your Claude Console account.
2. Find your initials in the lower left corner and click them.
3. Select "Get help."

The two entry points sit in opposite corners and look different, which makes them easy to mix up. In the Help Center, the control is on the right and takes the form of a message icon. In the Console, the control is on the left and shows your own initials, and it takes a second click, on "Get help," to finish. Both routes lead to the same place, Anthropic's Support team, so a Claude API user needs to follow only one of them.